**Which skills feed `/policy-redraft` in the claude-for-legal regulatory plugin, and do their caveats survive into the draft?**

Two skills in Anthropic's regulatory-legal plugin supply its upstream inputs. `policy-diff` provides the per-requirement gap analysis, and `gap-surfacer` provides the gap tracker.

Their caveats are meant to survive. The `/policy-redraft` skill tells Claude to carry the upstream source tags and `[verify]` flags through into the redraft. Source tags record where a statement came from, for example `[Federal Register]`, `[web search — verify]`, `[model knowledge — verify]` or `[user provided]`. A `[verify]` flag marks an effective date, threshold, citation or requirement that came from model knowledge or an unverified source.